Claude's Connectors directory offers two ways to find a connector, meaning a link between Claude and an outside app or service. After selecting **Discover**, if that option is shown, the user can enter a service name in the search box or look through the categories. Selecting a connector opens its page. Every listing in the directory carries one of two labels: Verified or Community.